A team lead wants to start checking how fast components render, and later whether translations are in place. She dreads editing dozens of component files each time a new kind of check arrives.

The Verifiable React sample in Anthropic's anthropics/cwc-workshops repository is arranged so that this editing is unnecessary. Its verifiers, the pieces in `src/verify/verifiers/` that inspect a mounted unit and return structured `Check`s, are independent of components. Adding a new kind of verification therefore takes two steps: add a file, then register it. No component changes are needed. The sample's README names visual diff, perf budget and i18n as examples of verification that could be added this way. Those three are possible additions; the verifiers that the sample includes are `schema`, `invariants`, `dom-contract` and `a11y`.